**Which `type` values can I use when adding a Claude Tag Bundle credential by API?**

The Claude Tag API (beta, Claude Enterprise organizations only) can add four types. Pick by the secret that you hold:

| Type | Secret |
| --- | --- |
| `bearer` | An API key or token to send in an HTTP header |
| `basic` | A username and password |
| `gcp_service_account_key` | A Google Cloud service account's key file |
| `oauth2_jwt_bearer` | A private key for the OAuth 2.0 JSON Web Token (JWT) bearer flow |

The two names containing "bearer" are easy to confuse. A ready-made token or API key belongs in `bearer`, while `oauth2_jwt_bearer` takes a private key for the JWT flow.